**Q: Isn't the time saved by AI coding agents almost all in writing the code itself?**

No. Anthropic's 2026 State of AI Agents Report found that organizations reported time gains at nearly identical rates across the development lifecycle. Code generation was cited by 59% of organizations, but so were research and documentation (59%) and code review and testing (59%), and planning and ideation followed at 58%. Three other activities came in slightly lower: bug fixing and debugging at 54%, code refactoring and modernization at 54%, and codebase navigation at 52%. These percentages are the shares of organizations reporting time gains in each activity, and they do not measure how much time was saved.